For months, a bakery chain's ordering assistant has carried an odd extra part: a tiny relay hosted in a second cloud. Its author worked in Microsoft's environment and believed that Claude could be prompted only through Amazon, Google or Anthropic, so every question took a detour.

That belief is mistaken. Microsoft Foundry supports the Messages API, the interface for prompting Claude directly. It shares a single support entry with the Claude API, the three AWS platforms (Amazon Bedrock, Amazon Bedrock (bedrock-runtime) and Claude Platform on AWS) and both versions of Claude Models on Google Cloud, Anthropic managed and Google managed. That entry reads Available, for all models, and the API's status on Microsoft Foundry is stable.

If the relay exists only to reach a Claude model, the team can plan its removal and use the Messages API through Microsoft Foundry.